A sales-email assistant starts each thread on Claude Sonnet 5.6 and hands tricky negotiations to Claude Opus 5.6. A cleanup job also shortens old messages now and then. Both models keep thinking from all earlier turns by default, so the developer is puzzled when cache hits on the history fall after a handoff or a cleanup.

A model's default isn't the only thing that decides what stays. On the Claude API, a thinking block can also be dropped after a model switch or an edit to the history. The preserved thinking rules govern those cases, and they are what the developer should check for both the handoff and the cleanup job.

The drop matters for caching, because cached messages miss from a dropped thinking block onward.